To edit the instructions Claude Tag follows in a Slack channel, workspace or organization, open that scope's page in the admin console and use the General tab, which is also where the enable switch sits (Team organizations usually have just one switch, on the Slack page). For a workspace or channel, the same tab carries the `Model` choice, and for a channel it carries `How Claude participates` as well. The remaining settings are on the page's second tab, Advanced.